**Decision Guide: Five Choices a Protocol Writer Must Settle**

Several instructions in FDA-Clinical-Protocol-Template.md depend on facts about the trial. The template is a suggested format for NIH-funded Phase 2 and 3 drug (IND) and device (IDE) trials, included in the clinical-trial-protocol skill of the anthropics/healthcare GitHub repository.

**Are demographic sub-group analyses warranted? (9.4.7)**
If so, describe how the primary endpoint and the secondary endpoints will be analyzed by age, sex, race/ethnicity or another demographic characteristic. If not, give a justification, for instance that the study intervention is meant only for men or only for children.

**Will data be listed for each participant? (9.4.8)**
Either answer needs a sentence. State whether individual participant data will be listed by measure and time point.

**Is this an NIH Intramural Research Program study? (10.1.1)**
For these studies only, a statement referencing compliance with NIH Human Research Protections Program policies and procedures is adequate for the Informed Consent Process subsection. Other studies do not have this shortcut.

**Will screening have its own consent? (10.1.1)**
Say so in the protocol. When no separate screening consent is used, participants must sign the study consent before any screening procedure takes place.

**Do participants need special materials? (10.1.1.1)**
Describe them if needed; Braille, another language and audio recording are the template's examples. In any case, this subsection lists the consent and/or assent documents submitted with the protocol, including forms, printed or web-based materials and phone scripts, and shows that the consent form contains all required regulatory elements.

The skill's README warns that the protocols it generates are preliminary and do not constitute FDA or Institutional Review Board (IRB) determination or approval.